Every Friday, a support lead at a software company reads her documentation bot's replies beside a sheet of approved answers and ticks the ones that match. It takes hours, and the bot changes more often than she can review it.

The Claude Cookbook guide "Retrieval augmented generation" automates that check with an LLM judge, a model that grades another answer. Its Python function `evaluate_end_to_end(answer_query_function, db, eval_data)` handles each item like this:

```python
query = item["question"]
correct_answer = item["correct_answer"]
generated_answer = answer_query_function(query, db)
```

Claude Sonnet 5.5 then compares the generated answer with the correct one. The function finishes with:

```python
accuracy = correct_answers / total_questions
return accuracy, results
```

`accuracy` is correct answers divided by total questions, and `results` is a list of true/false values, one per question. A full run can be slow and may meet rate limits depending on usage tier, so it can be skipped to conserve tokens.